**Output styles in Claude Desktop Code sessions**

Claude Code output styles came to Code in Claude Desktop v1.44121.1, released 2026-09-02. The release provided several controls:

- An "Output style" submenu in the session menu for viewing and switching styles.
- A `/output-style` command for the same viewing and switching.
- A "New style…" option that drafted a custom style from a plain-language description.
- A default style setting in Settings › Claude Code.